A graduate student keeps her seminar notes as plain text files, with pound signs marking the headings and asterisks marking emphasis. Her supervisor has asked for the notes as a file that opens in Word, and she does not want to rebuild the formatting by hand.

Her notes are written in Markdown, and a plugin in the Claude marketplace converts that format. It is called Markdown to Word, and its listing is at claude.com/marketplace/plugins/markdown-to-word, where an "Add to Claude" link is shown. The plugin turns Markdown into a Word document. She pastes in the text and gets back a .docx file. The input can be notes like hers, a README, or an answer from the chat, so a reply she received during a conversation can be converted by the same steps.